**How do I make Claude Code's background processes start through our company launcher? I've seen both a setting and an environment variable mentioned. Which one wins?**

The setting is `processWrapper`. It prefixes your corporate launcher onto Claude Code's background supervisor (the process hosting background agents), the supervisor's workers, and other background processes that the launcher covers.

`CLAUDE_CODE_PROCESS_WRAPPER` is the equivalent environment variable, and when both are set, the variable takes precedence. Don't export it from a shell, though. The supervisor inherits the environment of whichever shell started it first, so an export may never arrive. Deliver the variable through managed settings or `~/.claude/settings.json`. A supervisor that's already running keeps its old launch configuration until you run `claude daemon stop --any`.